**Q: Can I nest orchestrators in Claude Managed Agents, so my lead lists another lead? What about an agent listing itself?**

Nesting isn't allowed. An agent that has `multiagent` set can't be listed as another agent's subagent (an agent it delegates tasks to), and it can't go in another agent's `workflows.predefined_agents` (the agents that its background workflow runs may use).

Listing itself is allowed, in either list, with `{"type": "self"}`:

```json
{
  "multiagent": {
    "type": "multiagent_20261001",
    "subagents": {
      "type": "enabled",
      "predefined_agents": [{ "type": "self" }]
    },
    "workflows": {
      "type": "enabled",
      "predefined_agents": [{ "type": "self" }]
    }
  }
}
```

On read-back, a `self` entry appears as the agent's own `id` and `version`. Managed Agents is in beta, and Amazon Bedrock doesn't support the `multiagent_20261001` type.